A client tool call, meaning a call to one of your application's own tools, can delay the Claude API's beta advisor tool. If the executor model calls both in one turn, the response ends with `stop_reason: "tool_use"` and the call to the advisor model stays pending. Run your tool and send its `tool_result` blocks as usual, with the advisor tool still listed in `tools`. The advisor call executes at the start of that next request.